# Choosing the URL and credential for Get Review Item on each platform

The beta Compliance API endpoint `GET /v1/compliance/review/items/{item_id}`, called Get Review Item, retrieves a message that Anthropic flagged for your organization's review. The path ending stays constant, but the base URL and the way you authenticate depend on where you use Claude.

**You use the direct Anthropic API.** Call `https://api.anthropic.com/v1/compliance/review/items/$ITEM_ID` and pass the credential as a bearer token:

```bash
-H "Authorization: Bearer $ANTHROPIC_API_KEY"
```

**You use Claude Platform on AWS.** Do not use `api.anthropic.com`. The host is regional and includes your AWS region:

```
https://aws-external-anthropic.$AWS_REGION.api.aws/v1/compliance/review/items/$ITEM_ID
```

Requests here are signed with AWS SigV4 credentials rather than carrying a bearer token.

**You use Google Cloud (Anthropic managed).** The Compliance API path is appended to a prefix that names your project, the `global` location and `claudeOrganization/invoke`:

```
https://claude.googleapis.com/v1/projects/$ANTHROPIC_GOOGLE_CLOUD_PROJECT/locations/global/claudeOrganization/invoke/v1/compliance/review/items/$ITEM_ID
```

The `Authorization` header again holds a bearer token, but the token is a Google application-default access token printed by the `gcloud` CLI:

```bash
-H "Authorization: Bearer $(gcloud auth application-default print-access-token)"
```

**What all three share.** Each platform's curl call includes `-H 'anthropic-version: 2026-10-21'`.

| Platform | Host | Authentication |
|---|---|---|
| Direct Anthropic API | `api.anthropic.com` | Bearer `$ANTHROPIC_API_KEY` |
| Claude Platform on AWS | `aws-external-anthropic.$AWS_REGION.api.aws` | AWS SigV4 signature |
| Google Cloud (Anthropic managed) | `claude.googleapis.com` | Bearer token from `gcloud` |

In every case `$ITEM_ID` is the item's ID, which for a message is an ID such as `msg_...`.